The Compliance API offers a way to review how an IP allowlist has been modified: its Activity Feed records changes to the list so that you can audit them. This depends on having set up the Compliance API for the organization. The allowlist itself is a beta feature of Claude Platform and Claude Enterprise organizations that permits covered requests only from listed IP ranges.